Tomás, a solo developer, generated an Ed25519 key pair into `key.pem`, added the matching TXT record to the apex of his domain, and waited for it to propagate. What remains is proving to the official MCP Registry (currently in preview) that he holds the key, so that he can publish under his domain's namespace.

DNS login with the `mcp-publisher` CLI does this. He extracts the private key from the file with OpenSSL and passes it to the command:

```bash
MY_DOMAIN="example.com"

PRIVATE_KEY="$(openssl pkey -in key.pem -noout -text | grep -A3 "priv:" | tail -n +2 | tr -d ' :\n')"
mcp-publisher login dns --domain "${MY_DOMAIN}" --private-key "${PRIVATE_KEY}"
```

The Ed25519 path needs OpenSSL 3.0 or later. On macOS the system `openssl` binary is LibreSSL, so Mac users install OpenSSL 3 with `brew install openssl@3` and call that binary explicitly in place of `openssl`.